**Lower effort works, a top level returns 400**

Consider code that succeeds at lower effort levels on the Claude API and then gets a 400 error when effort is raised to one of the highest levels, even though the model lists that level as supported. One cause to check is the pairing of fields in the request. Certain `thinking` settings are not accepted alongside the top values of `output_config.effort`, so valid levels have to be worked out for the specific model and `thinking` combination.